**Q: I just installed Anthropic's Bio-Research plugin and saw something about risk assessment for research projects. What is it, and where does it fit?**

You saw Risk Assessment and Assumption Analysis, which is Skill 2 within the scientific-problem-selection skill of the Bio-Research plugin. The plugin lives in Anthropic's knowledge-work-plugins repository on GitHub. Skill 2 helps scientists identify the risk in a project systematically, put numbers on it and manage it, and its method is rigorous assumption analysis: working out what a project takes for granted and how likely each of those things is to hold. It is meant to follow Skill 1, because it builds directly on the Problem Ideation Document that Skill 1 produces.